Position, colors, and consent behavior are the three settings of a cookie consent banner that a site owner can describe to Claude in plain language. When the site itself changes, the owner can likewise update the site's documents. These two abilities come from the plugin titled "iubenda: Privacy policy & cookie banner" in the Claude marketplace, which sets up the banner that gathers cookie consent from visitors.